**Anthropic Ruby SDK 1.81.0: unknown events and analytics pages**

Version 1.81.0 of the Anthropic Ruby SDK, released on 2026-10-20, changed how the client handles server-sent events: it began yielding events whose event names it does not recognize. The same version added two fields to analytics report pages, `data_refreshed_at` and `has_more`. The first change was made in the client, and the second was an API addition.